**We tightened our IAM policy yesterday. How can I tell whether the agent server can still write secrets?**

Run `validate-store`, which is meant for after any policy change as well as before the first start. On a self-hosted Claude Managed Agents server, the command makes a test secret under your `secret_store` prefix, reads it, and deletes it, all without starting the server. On a host:

```bash
./cma-server validate-store -config /etc/cma-server/config.yaml
```

Success looks like a final line that says `pass` and exit code `0`. Run it where the server runs and with the server's environment. If your store is Azure Key Vault, run the check against your key vault before you depend on it.